**Q: A colleague told me the employment-legal plugin marks all citations as unverified unless I hook up a research tool. True?**

Your colleague is right. The cold-start-interview skill in claude-for-legal's employment-legal plugin advises connecting a research tool before your first review. Its message to the user reads: "Without one, I'll flag every citation as unverified — with one, I verify them against a current database."

How you connect depends on where you run the plugin. In Cowork, go to Settings → Connectors. In Claude Code, authorize the tool when a skill prompts you for it.